Claude Code generates and runs tests to verify that a bug is resolved and that surrounding behavior remains stable, according to Anthropic's article "Fix software bugs faster with Claude" (October 28, 2025). One suggested prompt is "Write a test that reproduces this bug." After the tests pass, the developer can enter:

```
> Commit these changes and open a PR
```

Claude Code then generates descriptive commit messages, writes clear pull request (PR) descriptions, and links changes and tests.